The Magic Patterns plugin is an entry in the Claude marketplace, found at claude.com/marketplace/plugins/magic-patterns. It lets a user discuss Magic Patterns designs and iterate on them directly from Claude. The listing's short description reads "Discuss and iterate on Magic Patterns designs", and the page carries an "Add to Claude" button for adding the plugin.